"Content Specifications" is a heading in the `design-handoff` skill, which generates developer handoff specs and belongs to the design plugin in Anthropic's GitHub repository anthropics/knowledge-work-plugins. According to the skill, this part of a handoff has five items: character limits, truncation behavior, empty states, loading states and error states. It is one of five areas that the skill says a handoff should include.